A developer at a staffing firm lets recruiters ask database questions in plain English. His prompt is one long paragraph that mixes table definitions, sample queries and the question, and he wants a clear layout.

The Claude Cookbook guide "Text to SQL with Claude" (published September 23, 2024) gives one in Python. Its chain-of-thought prompt, which has Claude work through steps before writing SQL, has five parts in order: a role line, the schema, worked examples, the question and the output instructions.

```python
return f"""You are an AI assistant that converts natural language queries into SQL.
Given the following SQL database schema:
<schema>
{schema}
</schema>
Here are some examples of natural language queries, thought processes, and their corresponding SQL:
<examples>
{examples}
</examples>
Now, convert the following natural language query into SQL:
<query>
{query}
</query>
Within <thought_process> tags, explain your thought process for creating the SQL query.
Then, within <sql> tags, provide your output SQL query.
"""
```

He supplies `schema`, `examples` and `query` as strings, and the XML tags mark where each part begins and ends.